Claude Code is described in Anthropic's article "Build responsive web layouts" (October 10, 2025) as a systematic refactoring partner for responsive issues that span multiple stylesheets or affect an entire application. The article sets it apart from browser-based tools on three points. It explores the project's file structure, it identifies viewport-specific problems (faults that appear only at certain screen sizes) across multiple files, and it proposes fixes that maintain the existing architecture.